**I log every frame from the TypeScript Agent SDK, and lots of them have no `user_message_uuid`. When is it normal for it to be missing?**

Claude Code uses `user_message_uuid` to echo the `uuid` of the message a turn is answering, and it leaves the field out in four cases:

* Reply frames other than the first replies. First replies are the turn's first reply and the first one after the answered message changes.
* Subagent frames.
* Turns that answer no message of yours, or that answer a message you sent without a `uuid`.
* Results that answer no message you sent, such as the zeroed result after a worker process crashes.

Treat the field as optional in your handler. Bind the reply when a first reply carries it, and don't expect later reply frames to repeat it.